The fast decision tree in the Video SDK Flutter preflight runbook maps symptoms to likely causes, and its first entry concerns a join that fails immediately. The runbook, part of the Zoom plugin in anthropics/knowledge-work-plugins, attributes that symptom to an invalid or expired token or to a session field mismatch. The session fields it names elsewhere are `sessionName`, `userName` and role type, and the token is a backend-generated JWT.